An engineering manager keeps getting requests to build small internal apps for other departments, and he has no developers to spare. He is looking for an account from a company that avoided such a build.

Matt Benyo, Director of AI Initiatives at Jamf, gave one, quoted in Anthropic's Claude Cowork deployment guide. Jamf wanted its performance review spreadsheet to be usable and encoded it as a Claude Cowork skill. In Benyo's words: "We built a skill that turns a complex performance review spreadsheet, seven competency facets, branching logic by level and role, into a guided, interactive experience in Claude Cowork. What would have required a team of engineers building a custom React app, Claude Cowork delivered in 45 minutes. And it's more adaptive than anything we would have built."

The comparison with a React app and the judgment about adaptiveness are Benyo's own claims about Jamf's project.